**I'm building a web app with Claude in the desktop app. Do I need to keep describing what the page looks like, or can Claude actually see it?**

Claude can see it. When you run your dev server in Claude Code Desktop, the Code tab of the Claude desktop app, your app opens in the Browser pane. Claude can view the running app, test endpoints, inspect logs, and iterate on what it sees. You could ask, for example, "Check the running app's signup page and fix the broken layout."

The Browser pane isn't limited to your own project, since it can also open external sites. Like the chat, diff, terminal, and file panes, it can be dragged into whatever layout you prefer.